A podcast editor receives a file ending in `.pcm` from a colleague's recording bot. He wants to listen to it and then turn it into something he can send to a co-host, but he has no idea what settings it was recorded with.

If the bot was built with the Zoom Video SDK for Linux, the partner-built Zoom plugin's guide (anthropics/knowledge-work-plugins) has the numbers: captured raw audio is 16-bit PCM at 32 kHz, mono. Its commands state that format explicitly, with `-f s16le` for the 16-bit samples, `-ar 32000` for the rate and `-ac 1` for one channel.

To listen:

```bash
ffplay -f s16le -ar 32000 -ac 1 output/audio/mixed_audio.pcm
```

To convert to MP3:

```bash
ffmpeg -f s16le -ar 32000 -ac 1 -i audio.pcm output.mp3
```

He substitutes his own filename in either command and leaves the three format flags as they are.